A front-end contractor, Tomás, has been asked to add live video rooms to a yoga studio's booking site. The site runs on Nuxt today, and the owner is thinking about moving to Next.js next year. He wants examples that fit either stack.

The `build-zoom-video-sdk-app` skill in the Zoom plugin for Claude (in the anthropics/knowledge-work-plugins repository) describes Zoom's Web Video SDK as JavaScript/TypeScript. Its web guide, `web/SKILL.md`, links two example files that match his situation. `web/examples/framework-integrations.md` covers integration patterns for Next.js and for Vue/Nuxt. `web/examples/react-hooks.md` covers the official React hooks library.

For the current Nuxt site, Tomás would open the framework integrations file. If the studio moves to Next.js, the same file has those patterns, and the React hooks example is there as well for any React components he writes.